The Claude Console displays the full value of an Anthropic API key only once, so the key should be copied as soon as it is created. A user who loses the key cannot view it in full again and has to create a new one, using Create key on the API keys page.